Telemetry destinations have their own set of methods in Claude's Admin API. A destination is the OTLP endpoint, plus authentication, that the Claude API sends OpenTelemetry spans to. Creating one is only the first operation: the telemetry destinations API can also list destinations, test them, change them and delete them. It further includes methods that add one workspace to a destination or remove one workspace from it. On the Claude API, a Console Admin API key is always refused for changes to destinations.